**The `storedVersions` patch has a precondition**

Patching `storedVersions` to `["v1beta1"]` on the four Agent Sandbox custom resource definitions (CRDs) records `v1beta1` as the only version stored on the cluster. In the self-hosted Claude Managed Agents migration on Google Kubernetes Engine (GKE), that patch is safe only after every sandbox, claim, template and warm pool has been re-stored as `v1beta1`. Kubernetes doesn't check whether the re-storing happened. An object that was skipped can be neither read nor deleted once `v1alpha1` is gone.

```bash
kubectl patch crd sandboxes.agents.x-k8s.io --subresource=status \
  --type=merge -p '{"status":{"storedVersions":["v1beta1"]}}'
```